**The mcp-builder checklist on `any` and async return types**

Anthropic's mcp-builder skill, in the anthropics/skills repository, includes a guide to writing Model Context Protocol (MCP) servers in Node and TypeScript with v1 of `@modelcontextprotocol/sdk`. Its quality checklist forbids the `any` type in these words: "No use of `any` type - use `unknown` or proper types instead". The next item requires all async functions to have explicit `Promise<T>` return types. The guide is intended only for projects already on v1 of the SDK.